The Python environment is the likely culprit when an upgrade of the Anthropic Python SDK seems to have delivered none of the new features you expected. In that case the environment is probably still loading an older version of the `anthropic` package, even though the latest one was installed. A runtime check reveals the version in use:

```python
import anthropic

print(anthropic.__version__)
```

An older number in the output confirms that the program is not running the upgraded SDK.